**Q: Our plant has its own trade study form. I take it the Claude for Manufacturing skill uses that for the memo instead of its own styling?**

Correct. The trade-study-report skill has the decision memo follow the plant's trade study template, which it treats as a controlled document per `../../../shared/artifact-style.md`. When no template is on file, the memo uses a plain neutral format and names the missing template. The house artifact style is allowed in only one of the two outputs: a separate internal comparison view may use it, while the memo itself never does. That holds even without a plant template, where the fallback is the plain neutral format.